To flag entries that appear inconsistent, incomplete or inaccurate, a trial's data system can run internal quality checks such as automatic range checks, alongside password protection. Such a system, compliant with 21 CFR Part 11 and supplied by the Data Coordinating Center, receives clinical laboratory data as well as clinical data such as adverse events, concomitant medications and expected adverse reactions, with the clinical data entered straight from source documents. This description is example wording, offered as a guide for authors to adapt, under heading 10.1.9.1 of the NIH/FDA protocol template used by the clinical-trial-protocol skill in Anthropic's anthropics/healthcare repository.